A wedding photographer named Ines keeps every client shoot on one computer. She likes the idea of an assistant reorganizing her folders but hesitates: what if it moves or removes the wrong thing, and she cannot get it back?

The marketplace listing for Desktop Steward, a plugin that lets Claude work with files through the Desktop Steward app on the user's computer, addresses that worry directly. It describes the work as done "safely" and makes two specific promises: "Asks before anything risky, every change can be undone." The first means Ines is asked before a risky step goes ahead. The second covers changes already made, which the listing says can all be reversed. These are the listing's own claims about Desktop Steward, and they are the terms Ines has to weigh when deciding whether to let Claude tidy her folders.